Answering heartbeats is a job for both message handlers in a Zoom RTMS client, since the signaling socket and the media socket each send their own. The Zoom plugin's RTMS lifecycle guide, in the anthropics/knowledge-work-plugins repository, has the client respond on the same socket and echo the incoming `timestamp` in its answer. The heartbeat is the keep-alive request, `msg_type: 12`, and the answer is `msg_type: 13`. The media socket's handler looks like this:

```javascript
case 12:  // Keep alive
  mediaWs.send(JSON.stringify({
    msg_type: 13,
    timestamp: msg.timestamp
  }));
  break;
```